An application security analyst at a retailer spends Monday mornings copying vulnerabilities by hand into the ticket tracker, then going back to update the same items in a second place when tickets close. Her scanner is Claude Security, in beta for Claude Enterprise accounts, and the Claude Security API removes the double entry. The API lets her pull findings into ticketing, vulnerability management, and reporting tools, and resolve them from those tools as well. Triage and status then live alongside everything else her team uses. To begin, she creates a personal access token in Claude Security settings and then builds the sync between the Claude Security API and her tracker.